**Q: One of our packages has a LICENSE file that says MIT while the file headers say GPL. My understanding is that the ip-legal `/oss-review` skill scores that kind of mismatch as High. Is that right?**

A: Yes. In Anthropic's claude-for-legal ip-legal plugin, `/oss-review` assigns 🟠 High when the license file says one thing and the headers say another. Two other cases share that level. One is weak copyleft, the family that includes LGPL, MPL and EPL, when it carries obligations the team hasn't set up for, such as file-level disclosure or NOTICE requirements. The other is a dual-licensed package where it is ambiguous which license was chosen. High sits below 🔴 Critical and above 🟡 Medium on the skill's scale.